A container port's software group is building a crane-scheduling planner. One engineer wants to pause the project until the company can get into the restricted sibling of the model they were testing, assuming that the restricted one must be smarter.

The wait would buy no extra capability. Claude Mythos 5.2, whose Claude API ID is `claude-mythos-5-2`, has the same capabilities as Claude Fable 5.2. What separates the two is who can call them. Claude Mythos 5.2 is offered to organizations that have been verified through one of Anthropic's verification programs; the Cyber Verification Program is one example. Claude Fable 5.2 is open to all customers on the Claude API.

An organization that holds such a verification can put `claude-mythos-5-2` in its requests. The port team, which does not, can build today with `claude-fable-5-2`.